The README of regulatory-legal, a plugin in Anthropic's claude-for-legal repository, gives this advice: "Connect a research tool first — the citation guardrails depend on it." The plugin still works without one. In that case, however, every cite is tagged `[verify]`, and the reviewer note above each deliverable records that sources weren't verified. With a research tool connected, the plugin does more of the verification for the user.